After retiring a nightly batch job, an engineer at a tide-forecast app destroys three Terraform resources: the job's service account access in a "forecasts" workspace, its access in the organization's default workspace, and a telemetry export. He expects three clean removals, yet the account is still present in the default workspace.

This is how the Anthropic Terraform provider behaves. Destroying `anthropic_workspace_service_account` normally removes the service account from the workspace, which is what happened in "forecasts". The default workspace is the exception: there, `terraform destroy` only sets the account's role back to `workspace_user`.

If the goal is to retire the account altogether, the resource to destroy is `anthropic_service_account`, which archives the account and its service account keys permanently. The third resource needs no follow-up, because destroying `anthropic_telemetry_destination` deletes the OpenTelemetry destination.